`server.agentIdentity.secretName` is the value in the server chart's values file that points a self-hosted Claude Managed Agents server on Kubernetes to its agent identity signing key, the key used to sign tokens that name agents. Create the secret first:

```bash
kubectl -n cma-server create secret generic cma-agent-identity --from-file=agent-identity/signing-key.pem
```

Then set `server.agentIdentity.secretName` to `cma-agent-identity`.